How much of an existing Claude API client survives a switch to AWS billing and access? The endpoints all do. A developer making the switch points the client at a new base URL, replaces the way it authenticates, and adds the `anthropic-workspace-id` header so that each inference or resource call names its target workspace. With those changes the code is talking to Claude Platform on AWS, the offering that Anthropic runs and AWS bills through AWS Marketplace.